**Is Claude Opus 5 a cheaper or a pricier replacement for Claude Opus 4.8? I keep hearing both.**

Both claims match Anthropic's data, because the answer changes with the effort level. The measurements used a 478-problem SWE-bench Pro coding subset, priced as a customer is billed, and the baseline was one Claude Opus 4.8 run at its shipped defaults.

Left at its default effort, Claude Opus 5 solved 12 more points of tasks than Opus 4.8 and cost 21% more per solved task. Set to `low` effort, Opus 5 still outscored Opus 4.8's default while costing about 30% of Opus 4.8's cost per solved task. The Opus 5 default figure averages two runs, and the `low` figure comes from one run.